**Q: I copied my Claude Code mod to `~/mods/git-branch`. How do I load it from there, and how do my teammates get it?**

For a session that you start yourself, pass the path of the mod's directory to `--plugin-dir` in your shell:

```bash
claude --plugin-dir ~/mods/git-branch
```

For other people, add the mod to a marketplace so that they can install it. Copying the directory out was a necessary first step for a mod Claude wrote. Such a mod otherwise loads only in the session that made it, and Claude Code eventually deletes that session's mods folder, once it is older than `cleanupPeriodDays`.